Workspace limits, the spend and rate limits for an individual Claude Platform workspace, follow two rules in relation to the organization. If they have not been set, they match the organization's limits. If they have been set and their total across workspaces exceeds what the organization has, the organization-wide limits still apply, as they do in every case.